**Is there a known pattern for having one model call check another call's work until it's good?**

*I keep pasting output back in and asking "is this right?" by hand. Surely someone has automated this.*

Yes. The Claude Cookbook has an agent pattern for this called the evaluator-optimizer workflow, published on December 19, 2024. It splits the job between two LLM calls. One call generates a response to the task. A second call evaluates that response and writes feedback. The feedback goes back to the generating call, which tries again, and the two keep alternating in a loop. In the recipe's Python code, the entry point takes the task and one prompt for each role:

```python
loop(task, evaluator_prompt, generator_prompt)
```